After carefully setting which systems a warehouse's AI agent may touch, an IT administrator assumes the job is done: the agent can only do what it is allowed to do. His manager asks whether that really rules out abuse. Anthropic's guide "Zero Trust for AI Agents" says it does not, under the heading of tool and resource misuse. Agents with tool access can be manipulated into using those tools maliciously, even within their authorized privileges. The guide states that traditional access controls can't prevent this attack, because the agent operates within its granted permissions. For the administrator, this means a manipulated agent could cause harm using only the tools that he approved, without ever stepping outside the permissions he configured.